**Turns that can never be handed to a batch**

Some paused turns are ruled out of batch processing by their own settings. Suppose a turn starts on `/v1/messages` with Resumable Messages enabled (beta header `resumption-2026-10-08`), pauses, and the developer considers finishing it in a Claude Message Batch. Resuming on the original endpoint is the rule for any turn, and here there's no alternative if one of two fields is set. Those fields are `fallbacks` (C#, Go: `Fallbacks`) and `speed` (C#, Go: `Speed`).